**No `deleted_at` field on local sessions**

`deleted_at` does not exist on the Compliance API's local session object, the record of a session run on a Claude Enterprise user's machine. In Claude for Microsoft 365 and in the Claude add-ins for Google Docs, Google Sheets, and Google Slides, deleting a conversation takes place on the client only. The API does not reflect that deletion. The session continues to appear in `GET /v1/compliance/apps/sessions/local` until retention removes it.